**Local image to Claude from the shell: do I need to base64 it myself for `ant`?**

*I'd rather not paste a giant encoded string into my YAML.*

The `ant` CLI does it for you. Put `@` in front of the file path, and binary files are encoded as base64 automatically. You still declare `type: base64` and the `media_type` in the image source. This Messages API request sends a JPEG from the current directory to Claude Opus 5.6:

```bash
ant messages create <<'YAML'
model: claude-opus-5-6
max_tokens: 1024
messages:
  - role: user
    content:
      - type: image
        source:
          type: base64
          media_type: image/jpeg
          data: "@./vision-example.jpg"
      - type: text
        text: What is in the above image?
YAML
```

The supported media types are `image/jpeg`, `image/png`, `image/gif`, and `image/webp`.